**Q: I work in recruiting, and a colleague told me the Vibe Prospecting plugin for Claude is meant for finding candidates as well as sales leads, and that I wouldn't have to leave the conversation to use it. Did she get that right?**

She did, on both points. The Claude marketplace listing for Vibe Prospecting, a plugin that supplies B2B (business-to-business) data, names four uses: finding qualified leads, researching prospects, creating personalized outreach and identifying talent. The last of these is the one that matches a recruiter's search for candidates. As for where the work happens, the listing says that all four are done "directly within your chat," so talent searches take place in the Claude conversation just as lead finding, prospect research and outreach writing do.